`git.allowed_push_refs`, in the settings file of a self-hosted Claude Managed Agents server, names the branches that agents can push to. An entry with a trailing `/` matches every branch beneath it. With the entry below, a push to `agent/fix-tests` is allowed and a push to `main` is not. Omitting `allowed_push_refs` makes the agents' access read-only.

```yaml
git:
  allowed_hostnames:
    - github.com
  allowed_push_refs:
    - refs/heads/agent/
```